**Q: I thought that if a user tells Claude "remind me about my appointment" through the Claude API, Claude just schedules it. Isn't that built in?**

It isn't. In the reminder project from Claude Academy's "Building with the Claude API" course, Claude has no built-in mechanism for setting a reminder and doesn't know how to set one. The course presents this as a limitation of Claude without naming a model version.

You close the gap by supplying a custom tool, a capability that you as the developer build and give to Claude. The project calls it "set a reminder," and its job is to actually set the reminder in your system. It is one of the project's three tools, alongside one that gets the current date time and one that adds a duration to a date time.